# Zoom OAuth Scopes: Access Level and Reach

The Zoom plugin is a partner-built Claude plugin in the anthropics/knowledge-work-plugins GitHub repository that helps plan, build and debug Zoom integrations. It includes an OAuth scopes reference at `skills/general/references/scopes.md`. That file defines a scope as a permission requested during OAuth authorization, and the scopes determine what an app can access.

A Zoom scope name, as the plugin's reference describes it, answers two questions: what the app may do with a resource, and whose data it may reach.

The first question is answered by the word after the resource name. `resource:read` grants read-only access, `resource:write` grants read and write access, and `resource:master` grants full access including delete. In this form, each is limited to the current user. Appending `:admin` produces `resource:read:admin`, `resource:write:admin` and `resource:master:admin`, which keep the same level of access and extend it to all account users.

The second question depends on the OAuth type, because different types have different scopes available. User OAuth scopes carry no suffix, so `meeting:read` reaches only the data of the authenticated user. Admin OAuth scopes end in `:admin`, so `meeting:read:admin` reaches data for every user in the account.

A third type, Server-to-Server (S2S) OAuth, also uses admin-level scopes with the `:admin` suffix, and its example scope is likewise `meeting:read:admin`. It gives access to all users in the account, but it involves no user login and no user consent. The reference says that S2S OAuth is intended for backend integrations.